**I ran into an "advisor" option among the multiagent types for Managed Agents. What does it control?**

It decides whether a session's primary thread can consult an advisor model. In the beta Claude Managed Agents API, the setting is `BetaManagedAgentsMultiagentAdvisor`, and its parameter counterpart is `BetaManagedAgentsMultiagentAdvisorParams`. Each is a union of two variants, one enabled and one disabled. For the first type they are `BetaManagedAgentsMultiagentAdvisorEnabled` and `BetaManagedAgentsMultiagentAdvisorDisabled`, and for the parameters they are `BetaManagedAgentsMultiagentAdvisorEnabledParams` and `BetaManagedAgentsMultiagentAdvisorDisabledParams`. Both types describe the permission in terms of the primary thread specifically.